**Get IP Allowlist**

Get IP Allowlist is an endpoint in the Claude API beta reference that retrieves two things about an organization: its IP allowlist, and whether that allowlist is enforced. The request is a `GET` with no path parameters.

```
GET /v1/organizations/ip_allowlist
```

A `POST` to the same path is a different operation, Replace IP Allowlist, which writes a new list.